The `env` object inside the `settings` input is how the Claude Code Base Action passes custom environment variables to Claude Code. Its values are available during the Claude Code session, and they can reference GitHub secrets, as `DATABASE_URL` does here:

```yaml
- name: Deploy with custom environment
  uses: anthropics/claude-code-base-action@beta
  with:
    prompt: "Deploy the application to the staging environment"
    settings: |
      {
        "env": {
          "ENVIRONMENT": "staging",
          "API_BASE_URL": "https://api-staging.example.com",
          "DATABASE_URL": "${{ secrets.STAGING_DB_URL }}",
          "DEBUG": "true",
          "LOG_LEVEL": "debug"
        }
      }
    claude_args: '--allowedTools "Bash(git:*),Read,Glob,Grep"'
    anthropic_api_key: ${{ secrets.ANTHROPIC_API_KEY }}
```